To get a user's words to a backend Claude Managed Agent unchanged, and the agent's answer back unchanged, the chat-side Claude needs a script. On the opening turn it calls `list_agents` if it needs to, starts a session with `create_session`, forwards the user's text verbatim through `send_message`, waits with `wait_for_idle`, and shows the `reply` word for word. Each following turn needs only `send_message` and then `wait_for_idle`. Drawing on its own knowledge or rewording the backend's output is ruled out. This script is the relay-mode Project instruction recommended by the Managed Agents MCP server (TypeScript) quickstart in anthropics/claude-quickstarts.